**Why LibreOffice and Python appear in the Excel demo**

Recalculating spreadsheet formulas is the job given to LibreOffice in the Excel example of the anthropics/claude-agent-sdk-demos repository. Alongside it sits a Python interpreter, at version 3.13.5, and a virtual environment in which the required Python packages are installed. These three items together, LibreOffice, Python 3.13.5 and the virtual environment, form the prerequisite setup of the Excel demo agent in `excel-demo/agent`.